On Claude Platform on AWS, the Usage and Cost Analytics API takes the place of the legacy Usage and Cost API. Organizations on that platform should use it for usage and cost reports and should not build on `/v1/organizations/usage_report/messages` or `/v1/organizations/cost_report`. The Usage and Cost Analytics API is in beta and has more grouping and filtering dimensions than the legacy API.